Turn 3 of a thinking and tool use conversation on the Claude API opens with a new `user` turn outside the tool use cycle, so Claude generates a new thinking block. On models that strip previous thinking blocks, namely Opus models before Claude Opus 4.5, Sonnet models before Claude Sonnet 4.6 and Haiku models through Claude Haiku 4.5, the earlier thinking tokens stop counting toward the context window. Every other previous block still counts, and so does the thinking in the current `assistant` turn.